**I'd guess a bank like bunq cares about Anthropic's safety stance and not only benchmark scores. Has bunq said so?**

It has. In Anthropic's customer story about bunq, the neobank's team ties Anthropic's priorities to its own mission: "Anthropic's focus on trust, safety, and reasoning aligns perfectly with bunq's mission to make life easy without ever compromising security." The team also regards its use of AI as early, saying, "We're just scratching the surface of what AI can do for banking." Benchmarks did matter too, since bunq selected Claude after extensive A/B testing, but the team named trust and safety alongside reasoning when describing the fit.